Removing an SSH connection in Claude Desktop on Windows deletes the password saved for that connection as well. One condition prevents the deletion: a second connection in the app with the same **SSH host** and the same **SSH port**. While such a connection exists, removing the first one leaves the saved password in place.